Moving existing Claude API Message Batch code in PHP over to beta takes a small edit. Names such as `create()` and `resultsStream()` stay as they are in the Claude PHP SDK; the path gains one segment and becomes `$client->beta->messages->batches`. Betas can then be supplied at creation and again when results are read, because both of those calls take an argument named `betas:`.

```php
$batches = $client->beta->messages->batches;

$batch = $batches->create(requests: [
    ['customID' => 'req-1', 'params' => [...]],
], betas: [...]);

// once processingStatus === 'ended'
$results = $batches->resultsStream($batch->id, betas: [...]);
```